**Delete folder** is a Claude Desktop action that runs the remote host's `WorktreeRemove` hook for an archived SSH remote session. The user clicks it and confirms, and the hook can then delete the folder that the host's `WorktreeCreate` hook made for the session. It requires Claude Desktop 19.39161.0 or later and is limited to installs without the Enterprise Admin Console.